**Troubleshooting retention in Claude Enterprise**

Retention is how long conversation content is kept before deletion. The entries below cover results that surprise administrators.

**Old chats are never deleted.** The organization is probably on the default, which keeps content indefinitely until the organization or its members delete it. Set a custom retention window to get automatic deletion.

**A 7-day window, or no retention at all, can't be configured.** Thirty days is the shortest custom window, and this setting offers no zero-retention option.

**A chat started long ago outlived the window.** The clock runs from a chat's last message, not from its first. With a 60-day window, a chat opened four months ago that received a message last week is still well inside its window.

**An idle chat inside a project is still there.** A chat kept in a project follows the project's window instead of its own, and a project's clock runs from the project's last update.

**The Compliance API returns data older than the window.** The Compliance API, Claude's content-carrying record, has its own retention model. Its activity feed is kept for six years whatever window you set. The same six years apply to remote session transcripts, meaning sessions run on Anthropic's servers and not on a member's machine.

**Local Cowork or Claude Code transcripts are kept for a different length of time than remote ones.** Local session transcripts from these two products follow your custom window when you have set a finite one. When you haven't, they are kept for six years.